Claude Tag commands are Slack messages made of @Claude followed by the exact command word. Claude Tag is Claude working in a team's Slack.

```
@Claude !mute
```

- `!mute` quiets a thread and `!unmute` undoes it; muting is per thread by design.
- `!restart` resets a session that is stuck or has the wrong context.
- `!configure` returns the link to the channel's Configure page.
- `!status` asks whether Claude Tag is still working, and only the asker sees the answer.

The full list also includes `!fork`, `!help`, `!feedback` and `!scheduled`.